Each query to a tax newsletter's research assistant stuffs the request with long excerpts from past rulings just to work out which rulings are worth reading. As the collection grows, the developer watches those requests swell and looks for a leaner way to choose.

Summary indexed documents offers two advantages over traditional methods of retrieval-augmented generation (RAG), the common approach to searching documents with an LLM. It provides a more efficient way of ranking documents for retrieval, and it uses less context. Those qualities make it suited to exploring a large collection like this one.

To adopt it, the developer has Claude produce a concise summary for each ruling in the corpus. When a reader asks a question, Claude ranks the relevance of each summary to that question. The Claude Cookbook's summarization recipe has a code-based example: https://platform.claude.com/cookbook/capabilities-summarization-guide